Three evenings in a row, Noor has sat with failed checks in one window, reviewer comments in another and long run logs in a third, trying to see how they connect. She is improving the instructions her agent follows to tidy up survey data for a research lab.

For an Agent Skill, the most effective way to turn eval signals into improvements is to hand that work to an LLM. Noor should give it all three signals: the failed assertions (pass/fail statements about the output), the human feedback, and the execution transcripts (full logs of what the model did in each run). She includes the skill's current `SKILL.md` and asks the LLM to propose changes. It can synthesize patterns across failures, complaints and transcript behavior that would be tedious to connect manually. She then reviews the proposals and applies them.